**A conversation between two engineers about a clean audit**

"I replayed our captured conversations against Claude Haiku 5.5 on the Claude API," said the newer engineer. "It has preserved thinking, so editing earlier history invalidates later `thinking` blocks. Nothing was dropped. Are we done?"

"Possibly. Did those conversations actually send thinking back?"

"On most turns, yes."

"Thinking replayed on most turns with no dropped blocks means the harness needs no changes, and you can report exactly that. What did you set `prefix_mismatch_behavior` to?"

"I left it out."

"Set it to `"error"` or `"drop_block"` explicitly. The default isn't the same across models or surfaces, and with the field unset the check may be recorded and never applied."

"Next quarter we want compaction that summarizes old turns and keeps the recent tail verbatim."

"Keep-tail compaction has no natural append-only form unless you use the `compact-2026-09-04` beta, and background compaction is in the same position. Tools have a parallel case: changing a definition under the same name, or a connector re-listing its tools, lacks a natural append-only form without the `inline-tools-2026-09-15` beta. The rename-and-withdraw workaround for tools is seldom worth it. Check availability of either beta before planning around it."

"If we fix something in a way that affects behavior, how do we know quality held? We have no eval."

"Build a small one. Freeze 20-30 real captured conversations. Score each one by whatever is cheapest for your workload: a diff against golden outputs, a short rubric or an automated checker. Then have a runner replay a single configuration and show its pass rate beside the share of conversations that break."